**`-target` warnings and the plan check**

`-target` warnings are expected output when you run the Terraform removal command that ends Anthropic's access to an Amazon S3 bucket used with Enterprise Frontier Safeguards (EFS), in beta on Claude Platform. They don't signal a problem. The part to inspect is the plan: every resource it lists should be an `aws_iam_role` or an `aws_iam_role_policy`. Type `yes` only after confirming that, so that the removal touches the roles and their policies and your data is kept.